The `read_only` value of a Claude Tag Bundle credential can change after the credential is added. Even one created through the Claude Tag API (beta, Claude Enterprise organizations only) can become read-only because of a change in claude.ai. From then on the API can't rotate its secret, since an update to a read-only credential returns `400` with `credential_read_only`.